A volunteer maintains an open-source library on weekends with Claude's help. Two things bother her. Some edits break basic rules she cares about, such as writing the test before the code. Some finished changes arrive with nothing written to record them, so she has to describe and label them herself.

The listing for Scapegoat, a plugin in the Claude marketplace, names a mechanism for each complaint. The first is a guard that refuses edits that cross a line. The plugin's hard lines are fixed rules, and the listing gives "test first" and "nothing silent" as examples. The second is a check that no change ends without a commit message and a tag. So the guard applies at the moment of an edit, and the check applies when a change is ending. She can get both by choosing "Add to Claude" on the Scapegoat marketplace page.